The lbo-model skill in Anthropic's anthropics/financial-services repository covers the case where a user requests an LBO (Leveraged Buyout) model without attaching a template. Claude is told to ask: "Do you have a specific LBO template you'd like me to use? If not, I can use the standard template which includes Sources & Uses, Operating Model, Debt Schedule, and Returns Analysis." If the standard template is used, Claude copies `examples/LBO_Model.xlsx` as the starting point and populates it with the user's assumptions.